Where a thread's agent came from decides how Claude Managed Agents (beta) describes it. If the coordinator or a dynamic workflow defined the agent, the description is `inline`: the session agent's config carrying its own `name`, `description` and `system`, and lacking `id`, `version` and `multiagent`. If the thread is an advisor consultation, only `{"type": "advisor", "model": ...}` appears. Otherwise the thread holds a resolved config snapshot of `id`, `name`, `model`, `system`, `tools`, `skills`, `mcp_servers` and `version`. All three shapes arrive in one place, the `agent` field of `SessionThread`.